**I update a timestamp in my system prompt on every turn so Claude knows how long a job has run. Good approach?**

Anthropic's elapsed-time technique, measured on Claude Opus 5.5 on the Claude API, does it differently: the system prompt doesn't change at all. The clock goes at the end of the newest `user` message, as elapsed time in whole seconds:

```
[elapsed 252s]
```

Add a fresh clock before every request, and don't skip the first one. Clocks from earlier turns stay exactly where they were written. That rule protects prompt caching: with the history untouched, the cached prefix still matches on the next request, so only the new material has to be written to the cache.